**Q: So I reorganized my laptop over the weekend and dragged a few projects into a new folder. Now Claude Code says my worktree directory `belongs to a different repository`. A teammate saw `is a leftover worktree` instead. Are these two separate problems?**

Both messages have the same meaning. When you pass a name to `--worktree`, Claude Code by default uses a directory under `.claude/worktrees/<name>/` at your repository root for that worktree, a separate working directory with its own branch. These errors say that git ties the directory for that name to another location.

Copying or moving a project can cause this, which fits your weekend reorganization. Passing a different worktree name to `claude --worktree` gets you past either error.